Returning from a long leave, a backend developer named Kwame tries to recall how he used to check spending and activity numbers in Claude Code. He remembers two separate slash commands, but a coworker insists there is only one now. He asks whether he has to retrain his fingers.

Both of them are partly right. Claude Code 2.1.118 merged `/cost` and `/stats` into `/usage`, so `/usage` is the single command that holds what the two provided. The old names were kept, however. `/cost` and `/stats` both remain as typing shortcuts, and each opens the relevant tab of `/usage`.

Kwame can type `/cost` from habit and land on the matching tab, or type `/stats` for the other one. He can also follow his coworker and type `/usage` directly.